### Retry logic that loops over the same runner twice

Retry code sometimes catches an error and then repeats `for stream in runner` on the object it already has. That approach does not work with streaming tool use in the Claude API's Python SDK, because a second iteration over a consumed runner is not possible. After a streaming failure, the working approach is a fresh call to the beta helper `client.beta.messages.tool_runner(..., stream=True)`, started from a conversation history that the application recorded during the earlier pass.